The integration-management skill in Anthropic's corporate-legal plugin does not advise on indemnification claims or on breach of the purchase agreement. This post-closing M&A tracker limits itself to a flag when a counterparty refuses a consent or when a deadline is missed. What follows legally from either event is left to a lawyer; in the skill's words, "the legal analysis of consequences is the attorney's call."